Clinical-trial-forecast, Anthropic's skill that returns a probability of trial success with a cited report, keeps citations in short bracket forms under its report style guide:

```
[NCT…]  [PMID …]  [DOI …]  [URL …]  [guidance: …]  [registry: …]
```

The renderer converts these brackets into numbered footnotes. Full details are placed in an appendix rather than in the running text.